The admin page of a bakery franchise crashes on one row. It tries to format the refresh date of a collection of Claude add-ons that staff upload by hand, and the date is empty.

The empty value is expected. In the Plugins API for Claude Enterprise organizations, a marketplace (a collection of plugins) whose `source` is `manual` is never synchronized with a repository. No attempt is ever made, so its `sync_status` is always `null`. Any marketplace that is not synchronized also has `null` in `last_sync_ended_at` and in `last_sync_read_sha`. The page should handle those rows before formatting anything, as in this Python SDK loop (Enterprise Admin API key, `read:plugins` scope):

```python
client = anthropic.Anthropic()

for marketplace in client.organization.plugin_marketplaces.list(owner_type="organization"):
    if marketplace.last_sync_ended_at is None:
        print(f"{marketplace.name}: not synchronized")
    else:
        print(f"{marketplace.name}: {marketplace.last_sync_ended_at}")
```